Interleaved thinking on Claude Platform, meaning thinking between tool calls, works with models from five families:

- **Fable:** 5, 5.1, 5.2
- **Mythos:** 5, 5.1, 5.2, Mythos Preview
- **Opus:** 4.6, 4.7, 4.8, 5, 5.5, 5.6
- **Sonnet:** 4.6, 5, 5.5, 5.6
- **Haiku:** 5.5

Claude Opus 4.5 and Claude Haiku 4.5 are supported too, with a condition: they need the deprecated extended thinking plus the `interleaved-thinking-2025-05-14` beta.